`replyToMode` controls threading on chunked replies in the Telegram plugin for Claude Code, meaning long responses that are split into several messages. With `first`, the default, only the first chunk is threaded under the inbound message. With `all`, every chunk is threaded. With `off`, all chunks are sent standalone. Like the other delivery keys, it is changed with `/telegram:access set <key> <value>`.